Claude handles the consolidation and the analysis of multi-channel campaign data together. Given several data sources, for example figures from social, search and email campaigns, Claude processes them to spot patterns by channel, identify opportunities to reallocate budget, and deliver actionable recommendations. Done by hand, just compiling those channels into one unified view takes hours of work.